**Case study: what changed in the responses after an autocomplete feature dropped thinking**

A small team built a feature that suggests a one-line reply in a help desk, using Claude Sonnet 5.5 (`claude-sonnet-5-5`) on the Claude Messages API. Suggestions arrived too late to be useful, so the team set effort, the control for faster or cheaper responses, to `low` and timed the calls again. They were still too slow.

That measurement put the feature in one of the two situations that justify turning off thinking, the reasoning Claude does before it answers. The other situation, code built and tested without thinking that has yet to be retested, did not apply to this new feature.

The team sent `thinking={"type": "between_tools"}`, the off value for Claude Sonnet 5.5, which the model allows at `high` effort or lower. With up-front thinking gone, Claude Sonnet 5.5 begins its answer or its first tool call straight away, with no reasoning blocks ahead of it. These requests carried no tools, so each response was text only.

Two points went into the team's notes for later work. First, the effort setting stayed in the configuration, because effort still applies to the text and tool calls that Claude produces when thinking is off. Second, a planned version that gives Claude Sonnet 5.5 an order-lookup tool has to handle thinking blocks, since `"between_tools"` leaves progress updates in place and delivers them in that block type.